`.batches.results()`, called as `client.messages.batches.results(batch_id)` in the Anthropic Python SDK, gives an iterable of entries for a Message Batch (an array of Messages API requests submitted for batch processing). It is meant for a batch that has been processed, which is signaled by `.processing_status == 'ended'`. An entry whose `result.type` equals `"succeeded"` has its output at `entry.result.message.content`.

```python
import anthropic

client = anthropic.Anthropic()
batch_id = "batch_abc123"
result_stream = client.messages.batches.results(batch_id)
for entry in result_stream:
    if entry.result.type == "succeeded":
        print(entry.result.message.content)
```